Clicking **Verify** in Anthropic's Verification Portal starts the closing step of linking an AWS account, Google Cloud project, or Azure subscription. Verification checks for exactly the setup that the portal showed you for granting access in your cloud. Wait until the portal says that the account is linked, work through any further prompts that it presents, and finish by clicking **Done**.